The `DELETE` method on `/v1/environments/{id}` removes an environment from Claude Managed Agents (beta), where an environment is the reusable configuration template for session containers. The call returns HTTP status 204, which is the value a client should check for. Deletion is a separate operation from archiving: `POST /v1/environments/{id}/archive` makes an environment read-only and has no unarchive.